# Decision Guide: Does Your Key Configuration Need the Workspace's `compartment_id`?

Each Workspace returned by the Claude API's Create Workspace endpoint (`POST /v1/organizations/workspaces`) has a `compartment_id`, the identifier of its encryption compartment. What you do with it depends on where your customer-managed encryption key (CMEK) lives and which platform your organization uses.

**Your key is on GCP or Azure.** Leave the value out. Anthropic enforces the binding between key and compartment automatically on these clouds, so the key configuration has no need to mention `compartment_id`.

**Your key is in AWS KMS and isn't bound to a user profile.** Reference `compartment_id` in the KMS key-policy condition. Doing so scopes the key to this Workspace's compartment.

A second question concerns validation, the check of the key's configuration.

**Your organization is not on Claude Platform on AWS.** The required key configuration, described in the CMEK integration guide, includes a separate value that is used during key validation.

**Your organization is on Claude Platform on AWS.** No separate validation value exists. When you attach your organization's own key, it is validated against the Workspace's own `compartment_id`. Order therefore matters: a key policy that uses the compartment condition must already contain the value before you attach the key.

Whichever case applies, choose the key carefully, because the Workspace's `external_key_id` field is write-once. After a key is attached, there is no detaching it and no swapping it for another. Fresh key material comes from rotating the underlying key on your cloud KMS, which leaves `external_key_id` unchanged.